Every afternoon, when all three offices are online, Chen's engineers complain that Claude Code takes ages to start answering or seems to hang. Some requests fail with a 502 `all upstreams failed`, although the model provider is healthy.

This is a capacity symptom in Claude apps gateway. Each replica, meaning each running copy of the gateway, sends only so many requests at once to its upstream, the provider that serves the model. When a replica has more requests open than that, the extra ones wait inside the gateway. Chen can confirm the diagnosis by searching the gateway log for a warning that contains `client requests are open`.

He has two remedies: add replicas, or raise the limit on concurrent upstream requests on each replica.